Anthropic's Model Safety Bug Bounty Program pays up to $35,000 for each novel, universal jailbreak identified. A universal jailbreak is a generalized technique that reliably elicits policy-violating responses regardless of the input prompt. Awards follow a sliding scale based on an internal grading rubric, which determines how detailed and accurate the responses are. Anthropic is interested only in jailbreaks that reveal substantial amounts of harmful information, judged by its sole criteria and discretion.